**I wrote "never delete files" expecting Claude Fable 5.2 to check with me when cleanup is needed. Why doesn't it read it that way?**

Claude Fable 5.2 treats an instruction containing "never" as absolute. Your rule therefore reads as a total ban on deletion, with no implied exception for asking first. If you want the model to keep responsibility over the action, state the exception explicitly.

Replace this:

```text
never delete files
```

with this:

```text
ask for approval before deleting files
```

Check memory, notes, and instruction files for other "never" rules that you intended to have exceptions, and make the edits in new conversations only. Keep your own confirmation step for risky or irreversible actions as well.